Marta looks after a shared Linux machine where several students log in and use VS Code with Claude Code. She wants to know whether one student could read another's connection secret. She also can't find that secret in the usual place for a student who launches VS Code from a custom script.

The secret is the auth token for the `ide` MCP server, which the Claude Code VS Code extension runs for the Claude Code CLI. The extension stores the token in a lock file. On macOS and Linux, that file has `0600` permissions, so only the user running VS Code can read it.

The missing file is explained by the script, which sets `CLAUDE_CONFIG_DIR`. When VS Code starts with that variable in its environment, the lock file is written to `$CLAUDE_CONFIG_DIR/ide/` instead of `~/.claude/ide/`, and Marta finds it there.